**Collecting every page of Zoom GraphQL users**

Getting the whole user list out of the beta Zoom GraphQL API means repeating a 100-user query until the server reports no further page. Start with a null cursor and a true `hasNextPage` flag. After each response, append `edges.map(e => e.node)`, then copy `pageInfo.hasNextPage` into the flag and `pageInfo.endCursor` into the cursor. The partner-built Zoom plugin in anthropics/knowledge-work-plugins packages these steps in its GraphQL reference as `fetchAllUsers`, which relies on a `graphqlQuery` helper that sends the POST and hands back `data`.

```javascript
async function fetchAllUsers() {
  let allUsers = [];
  let cursor = null;
  let hasNextPage = true;
  
  while (hasNextPage) {
    const result = await graphqlQuery(
      `query($cursor: String) {
        users(first: 100, after: $cursor) {
          edges {
            node { id email firstName lastName }
          }
          pageInfo {
            hasNextPage
            endCursor
          }
        }
      }`,
      { cursor }
    );
    
    allUsers.push(...result.users.edges.map(e => e.node));
    hasNextPage = result.users.pageInfo.hasNextPage;
    cursor = result.users.pageInfo.endCursor;
  }
  
  return allUsers;
}
```